**Can I get a TypeScript union type of Claude Code's built-in tool names?**

You can derive one from `BUILTIN_TOOL_NAMES`, an alpha constant in the TypeScript Agent SDK that requires v0.3.301 or later. It is declared as a readonly tuple of string literals holding Claude Code's built-in tool names in alphabetical order, such as `Agent`, `Bash`, and `Read`. Indexing its type with `[number]` yields the union:

```typescript
import { BUILTIN_TOOL_NAMES } from "@anthropic-ai/claude-agent-sdk";

type BuiltinToolName = (typeof BUILTIN_TOOL_NAMES)[number];
```

The union covers only what the tuple lists. MCP tool names aren't included, and some built-in tools are left out too.